**Q: I read that Claude Desktop's "Sign in again to continue" card comes about once a month. Mine showed up in a Remote Control session. And is "Authentication required" the same thing?**

Neither case falls under the monthly pattern. The guideline of up to about once a month applies to local, WSL, and SSH sessions in the Code tab. When the `Sign in again to continue` card appears in a Remote Control session, look at Trusted Devices, which can ask for a more recent sign-in.

A message that starts with `Authentication required` is a separate case. It belongs to Claude Code's Not logged in error, so troubleshoot it as that error and not as the `Sign in again to continue` card.